**Is there a "completed" status for async tools?**

*I opened a call with `status: "running"` on the Claude Messages API, so I expect a matching value to close it. What's the string?*

You don't need one. Any `tool_result` block without `status: "running"` is a final result and ends the call, so you can leave the field out. Reuse the `tool_use_id` of the original slow call and put the outcome in `content`:

```json
{ "type": "tool_result", "tool_use_id": "toolu_01", "content": "227 passed, 1 failed: test_login" }
```

The call stops being a running call once this block is in `messages`. If Claude has ended its turn in the meantime, send the block in a new `user` message. Async tools are supported on Claude Opus 4.8 and newer models, without a beta header.